**Claude Code older than v2.1.302, direct to the Anthropic API, auto mode on. Conversation got too long for the server check and nothing compacted. Expected?**

Yes, for that version and connection. Before v2.1.302, Claude Code on a direct connection to the Anthropic API didn't compact a conversation that had outgrown auto mode's server-side check, which is the review that returns a safety verdict for the actions Claude requests. Compacting means shortening the conversation, and you can trigger it yourself. If a `gave no verdict` denial names `(the conversation is too long for the check)`, run `/compact` at the Claude Code prompt. Sending more messages without shortening the conversation only brings the same denial back.